Running Claude Tag setup takes an Owner in a Team or Enterprise organization. Free, Pro, Max, and Ultra are personal accounts, so their holders need to start a Team or Enterprise plan beforehand, while members of a Team or Enterprise organization who can't run setup should hand the job to an Owner. An account that also belongs to a second Team or Enterprise organization sees a workspace switcher and can change organizations and try again. The sign that your account can't run setup is that `claude.ai/admin-settings/claude-tag` loads a page titled **Set up Claude Tag**, offering **View setup guide** and **Go to chat**.